**How to find the import and export calls in the Zoom Whiteboard API**

These steps use the Whiteboard reference in the rest-api skill of the Zoom plugin, a partner-built Claude plugin in Anthropic's knowledge-work-plugins repository. Both import and export have a status endpoint that takes a `taskId` path parameter.

**Bringing a whiteboard in**

1. Upload a file for whiteboard import with `POST /whiteboards/files`.
2. Create a new whiteboard by import with `POST /whiteboards/import`.
3. Get the import status with `GET /whiteboards/import/{taskId}/status`.

An imported whiteboard file can be downloaded with `GET /whiteboards/{whiteboardId}/files/{fileId}`.

**Getting a whiteboard out**

1. Create a whiteboard export with `POST /whiteboards/export`.
2. Get the export generation status with `GET /whiteboards/export/task/{taskId}/status`.
3. Download the export with `GET /whiteboards/export/task/{taskId}`.

The two status paths are shaped differently. The export path has a `task` segment before the task ID, and the import path does not:

```
GET /whiteboards/import/{taskId}/status
GET /whiteboards/export/task/{taskId}/status
```

**Before writing the code**

Look up the scopes for each call separately. The reference notes that scope names are defined per operation and are frequently granular, and it directs developers to the Zoom API Hub operation page for the exact scopes before implementation. For the export calls, that means checking three operations: `Createwhiteboardsexport`, `Getwhiteboardexportdatagenerationstatus` and `Downloadwhiteboardexport`.

Take path names from the reference, which is intended for endpoint discovery and inventory. For orchestration patterns, turn to the skill's `../examples/` folder, which is not the canonical source of path names.